**Testing a plugin build before members get it**

Teams that want a test step between upload and release of an organization-owned Claude Enterprise plugin need new builds to sit in storage without going live. That is how a pinned plugin behaves, meaning one whose served version has been explicitly chosen. Builds sent through the Plugins API, and versions brought in by Git synchronization, stay unserved until somebody selects them. You can tell that a build arrived because `latest_version_id` advances, while `served_version_id` stays where it was. Pinning is permanent, and it shows as `served_version_pinned: true`.